Claude Code changed Clara Park's day-to-day engineering mainly in volume, the Delight.ai software engineer told Anthropic. She used to get through one or two tickets a day; now she can hand something off to Claude Code, step away, and come back when it is done. It also changed how she approaches architectural decisions. Instead of taking them straight to her manager or a senior engineer, she works through them with Claude Code first and arrives with options already on the table.